**Recipe pages that run on and on**

Cooking sites often wrap a short ingredient list in pages of stories and comments. The maker of a meal-planning assistant considered writing a trimming script in the sandbox to shorten what the agent reads.

Claude Managed Agents (beta header `managed-agents-2026-04-01`) has a setting for this. `web_fetch` runs on Anthropic's servers rather than in the sandbox, and its config entry accepts `max_content_tokens`, a ceiling on how much fetched page content is placed in the context. The value must be a positive integer, so zero and negative numbers are not valid. The setting applies to `web_fetch` only, not to `web_search`.

This Python SDK value goes in `tools` when calling `client.beta.agents.create`:

```python
tools = [{
    "type": "agent_toolset_20260401",
    "configs": [{"name": "web_fetch", "max_content_tokens": 20_000}],
}]
```

In the Claude Console, the same setting is edited in the **Raw** view of the agent's configuration.